**Q: We want to give our agent a big library of skills, but I'm worried about filling up its context. Should we keep the number tiny?**

Agent Skills are built so that an agent can keep many skills on hand with only a small context footprint. The reason is that a skill's full instructions load only when a task calls for them. At startup, each available skill contributes just its name and description to the context. The complete `SKILL.md` text comes in when a task matches the description, and referenced files are loaded later as needed. This staged loading is called progressive disclosure, and it is what lets a large library stay available cheaply in terms of context.